**Cowork started my session without one of my project folders**

*The app says a folder was left out. It's a symlink I keep in my main work folder, pointing to a directory elsewhere. Bug?*

No, that's a rule. A Cowork project folder that is reached through a symbolic link isn't mounted (made available to Claude in the session) when both of these hold: the link sits inside another of the project's folders, or inside a folder that a Cowork task on your task list uses, and it leads outside that folder. The session then starts without it, and the app tells you.

The fix is to replace that entry in the project with the actual folder you want, meaning the directory that the link points to.